A twelve-person marketing firm on Claude's Team plan has never set up single sign-on (SSO). The office manager wants everyone connected to HubSpot from Claude without walking each colleague through a login.

Claude-issued auth fits this firm. It is a beta identity source for Enterprise-managed auth, the Team and Enterprise feature that authorizes a connector once for a whole organization, and it needs neither an identity provider nor SSO. HubSpot is among the connectors in the beta.

The office manager should know exactly what gets verified. Claude checks organization membership only. It does not check SSO, multi-factor authentication (MFA), or the connector's own sign-in rules. Anthropic still recommends enforcing SSO for the Claude organization, even though Claude-issued auth works without it. Some connector providers set requirements of their own, such as SSO on their side, so the provider's setup guide needs a look first.